QTc >480 ms, or a rise of >60 ms from baseline, is an example of a QTc prolongation threshold that a protocol might define. Trials that require an ECG use a 12-lead recording and state whether QTc is calculated with the Fridericia or Bazett formula. Where cardiac assessments are required, left ventricular ejection fraction (LVEF) is measured by echocardiogram or MUGA scan, and the protocol sets the LVEF decline that triggers dose modification or discontinuation. These instructions come from the clinical-trial-protocol skill in Anthropic's life-sciences repository.